**Claude Code's managed settings and model choice**

Claude Code's managed settings, the configuration that sets its boundaries in a Claude Enterprise organization, can also pin Claude Code's default model. Their control over models ends there. Which models are available to Claude Code at all remains governed on the Models page in the organization settings. A platform lead who writes the managed settings can therefore fix the model that Claude Code starts on, while the set of models on offer is handled on that separate page.